Whether a Claude Managed Agents (beta) agent gets web access depends on the job description. If the described work needs the web, turn access on. If the job is open-ended or general-purpose, leave access off and explain to the user how it can be activated. The switch is the `enabled` value on the `web_fetch` and `web_search` tools. For a job that does call for searching, the Java SDK config on the agent toolset builder looks like this:

```java
.addConfig(BetaManagedAgentsWebSearchToolConfigParams.builder().enabled(true).build())
```